A graduate student studying multi-agent systems wants to see how one lead agent hands work out to many others. She has cloned anthropics/cwc-workshops and opened the Research Desk workshop, where a head of research agent dispatches one filing analyst per ticker, and each analyst delegates to sub-agent specialists. In the app, the agent definitions are left as stubs.

The finished file to read is `src/lib/provision.ts` in the `research-desk/solutions` folder. It covers TODOs 3 and 4 of the numbered `TODO(workshop-N)` stubs and contains the analyst coordinator and the `dispatch_analysts` tool. The head of research staffs the desk through a custom tool that the app's own server fulfils, and the dispatch handler is in a different solution file, `src/lib/orchestrator.ts`. Reading `src/lib/provision.ts` alongside that handler shows her both pieces, and she can copy either file over the app's version.